**The advisor runs server-side, so is its tool definition restricted to its own special fields?**

No. Besides its own parameters, the advisor tool in the Claude Messages API (type `advisor_20260301`, beta header `advisor-tool-2026-03-01`) takes the generic properties that every tool definition can have. There are four of them: `cache_control`, `allowed_callers`, `defer_loading` and `strict`.

These sit alongside the required `type`, `name` and `model`, and the optional `max_uses`, `max_tokens` and `caching`. Take care not to mix up two similar names. The `cache_control` property is one of the generic ones, while `caching` is the advisor tool's own on/off switch for caching the transcript that the advisor model reads when your request's main model consults it.